`fill_table` is the block in the `k12-lesson-plan-creation` skill's `lesson.json` (anthropics/k12-teacher-skills) for an organizer students write into, such as an observation log, comparison grid or evidence collector. When `rows` is a count, it gives blank rows. When `rows` is a list, it mixes filled and blank rows. The value below shows a worked first row followed by write-in space:

```json
"rows": [["cap","cape"], [], []]
```

A labeled row with blank cells, such as `[["Shell", "", ""]]`, needs an instruction line above it saying what goes in the blank: a ✓, yes/no, or a word.